**Q: When my MCP server's task fails, Claude only hears "Task failed". How do I pass along the real reason? Same question for cancellations.**

`Task failed` is Claude Code's last fallback. For a `tasks/get` response with status `failed`, include a top-level `error` object shaped `{ code, message, data }`, which the MCP tasks extension requires on a failed task. Claude Code tells Claude its `message`. Without that `message`, Claude gets `statusMessage`, and without either it gets `Task failed`.

Cancellation works differently. For status `cancelled`, Claude Code passes on `statusMessage`, so write the reason there. If you leave it out, Claude is told `Task was cancelled by the server`.